Tomás, a support engineer, wants to change a setting on a ticketing plugin in Claude Code. He runs `/plugin`, goes to the **Installed** tab, presses **Enter** on the plugin, and finds two similar menu items. Which one does he need?

The two items in a Claude Code plugin's details menu change different settings:

* **Configure options** appears when the plugin's manifest declares `userConfig` options that he can change. It opens the dialog for those options.
* **Configure** appears when a plugin from a marketplace includes a bundled MCP server, meaning a server that comes with the plugin. It sets that server's own `user_config` settings.

A single plugin can show both, as his does. For an option that the plugin's manifest declares, Tomás picks **Configure options**. For a setting that belongs to the bundled server, he picks **Configure**.